# Worked Example: Turning a Q1 Planning Recap Into a Zoom Doc

A user of the partner-built Zoom plugin for Claude asks: "Search for Q1 planning discussions and create a Zoom Doc from the recap." This is one of the example prompts in "Search and Act", a guide within the plugin's zoom-mcp skill in Anthropic's knowledge-work-plugins repository. The guide collects patterns for locating meetings and acting on them with the current Zoom MCP tools, and this request matches its four-step "Search Then Create a Zoom Doc" pattern.

**Step 1.** Search by topic.

```text
search_meetings
  q: "Q1 planning"
```

**Step 2.** Fetch the assets of the meeting that was found, passing its ID or UUID in place of the placeholder.

```text
get_meeting_assets
  meetingId: "MEETING_ID_OR_UUID"
```

**Step 3.** Switch to the dedicated zoom-docs-mcp server. No tool call is shown for this step, which changes the server that the final call goes to.

**Step 4.** Create the document, supplying a name in `file_name` and the body in `content`.

```text
create_file_with_content
  file_name: "Q1 Planning Summary"
  content: "# Decisions\n\n- ..."
```

The guide lists other example prompts beside this one. "Find meetings about the product launch in February and summarize them." asks for a topic search followed by a summary. "Look up last week's all-hands and pull the recording resources." asks for a past meeting's recording resources. The last example is treated differently: "I need to reschedule a meeting" is handed off to the plugin's REST API skill.